Hannah supervises a customer support team and asks her analyst whether an app could read the quality evaluations and interactions held in Zoom. The analyst wants the permission names and the API calls that go with them.

He can get the names, but not the calls, from the Zoom plugin in Anthropic's `knowledge-work-plugins` repository. Its `classic-scopes.md` reference lists Zoom's classic OAuth scopes, or named app permissions, and has a group headed QualityManagement with four entries. The scopes `qm_evaluations:read` and `qm_evaluations:read:admin` are both described as "Read evaluations". The scopes `qm_interactions:read` and `qm_interactions:read:admin` are both described as "View interactions".

Unlike the neighboring voicemail and recording entries, these four come with no list of associated APIs in `classic-scopes.md`. The analyst can tell Hannah which scopes exist and what they are described as doing, but that file does not map them to specific calls.